Two dental-supply brands merged and kept separate Claude Enterprise (claude.ai) organizations under one parent organization. An engineer at the smaller brand wants a team-listing tool for her side only, while head office wants a view of all teams.

The Admin API's groups serve both. A group connects members to custom roles, which is role-based access control, the `rbac` in paths such as `/v1/organizations/rbac_groups` and in scope names. Groups belong to the parent organization and every organization under it, not to one organization.

What a caller reaches depends on the key. The engineer's single-organization key can hold `read:rbac_groups` and `write:rbac_groups`, and it reaches the groups available to her organization. Head office needs a key that works across all organizations, which reaches every group. For listing with `GET /v1/organizations/rbac_groups`, the read scope is enough.